Someone testing a skill by hand and iterating on it during development has to choose where to do that work, as does a person running an individual, ad-hoc workflow or an end user interacting with a skill directly. For all three cases, Anthropic's "The Complete Guide to Building Skills for Claude" gives the same answer over the API: use Claude.ai or Claude Code.